**Q: I've looked all over the edit dialog and can't find a delete button for my Claude Code cloud environment. Does an Owner have to do it from the admin page?**

An Owner won't find one there either if the environment is Anthropic-hosted. Neither the environment dialog nor the **Cloud environments** page in admin settings offers an option to delete an Anthropic-hosted environment. What you can do is archive it: open an environment you created for editing, select **Archive environment** and confirm. Delete any network secrets you no longer want before that, because they can stay stored afterward.

Self-hosted environments are different. An Owner can delete a self-hosted environment from the **Cloud environments** page.